**Q: I often use Claude Code with no network. When the plugin marketplace can't do its `git pull`, can I make it hold on to the cache it already has?**

Yes, through an environment variable. Claude Code 2.1.90 added `CLAUDE_CODE_PLUGIN_KEEP_MARKETPLACE_ON_FAILURE`, which keeps the existing plugin marketplace cache when `git pull` fails. The changelog describes it as useful in offline environments, which matches your situation: the pull fails without a connection, and with the variable set the cached marketplace stays in place. The condition it responds to is the failed `git pull`.